A company comparing Microsoft Foundry with Google Cloud for running Claude will find records of Anthropic staff access on just one of three offerings. Foundry does not have the feature. The Google managed form of Claude Models on Google Cloud is a partner-operated platform without coverage. Access Transparency events, delivered in the Compliance API and read using Google Cloud credentials, come only from Claude Models on Google Cloud (Anthropic managed).